The Alpha Vantage MCP Server, a plugin in the Claude marketplace, opens up more than 200 global market indices. Beyond index data, it provides ETF profiles along with their sector allocations. It also reports three market-mover lists: the top gainers, the top losers and the most actively traded tickers.